**Remote links in the Jira Cloud REST API**

Remote links are external web links attached to a Jira Cloud issue. `GET /rest/api/3/issue/{keyOrId}/remotelink` lists them, and `POST` on the same path adds one with this body shape:

```
{"object":{"url","title","summary","icon":{"url16x16"}}}
```

A single remote link is read, updated or deleted with `GET/PUT/DELETE /rest/api/3/issue/{keyOrId}/remotelink/{id}`. These endpoints appear in the reference of the jira-api skill, part of the jira plugin in Anthropic's claude-tag-plugins repository.